Optimistic concurrency on a Claude Managed Agents agent update is switched on by including `version`, an integer of at least 1, in the `POST /v1/agents/{id}` request:

```json
{"version": 4, "system": "You summarize support tickets."}
```

The value is compared with the agent's current version, the sequential number of its latest immutable configuration. A mismatch returns a 409, after which the caller re-reads the agent and retries. Supplying `version` is optional, but it is the recommended default and fits interactive callers.